I assume that when an S3 mount fails in a Claude Managed Agents session on Amazon Bedrock, I find out through `session.error` events. Correct?

Correct. In a session that has an `s3_mount` or `s3_object` resource, `session.error` events report a failed mount or a failed copy. They also report a `working_directory` that cannot be created, and they can report other causes too, so a `session.error` event doesn't always point to one of those three problems.

These events matter because, in such a session, a Send Events request (`POST /anthropic/v1/sessions/{session_id}/events`) does not wait for the sandbox and succeeds even if the sandbox does not start. The same is true of a create-session request with `initial_events`, where the session is still created.